# Questions and Answers: Starting an ELA Differentiation Request

**Which file guides Claude on an English language arts lesson?**
In Anthropic's k12-teacher-skills GitHub repository, the `k12-lesson-differentiation` skill loads `references/ela.md` when the subject is ela. The file contains the English language arts (ELA) differentiation pedagogy.

**Can Claude pick only the rules that seem relevant?**
No. The file lists eight differentiation rules and says, "Apply all eight rules to every differentiated lesson."

**How many starting situations does the skill recognize?**
There are four. In Scenario A the lesson is already in the conversation, in B the teacher uploads it, in B2 the teacher links it by URL, and in C no lesson is present.

**A lesson was drafted earlier in the same chat. Does the teacher need to send it again?**
That is Scenario A, which covers a lesson produced or discussed earlier in the conversation. Claude is instructed to work from it directly and not to re-ask for it.

**What if the teacher asks for differentiation without supplying a lesson?**
Scenario C tells Claude to ask before going further. The teacher is invited to paste a lesson, share a file, or state the grade, the strand (reading, writing, or both) and the standard.

**Once a linked lesson has been fetched, can differentiation begin?**
Not yet. The fetch completes only Step 1 of the skill's process and is no substitute for Step 2, "Ground in standards." Skipping Step 2 after fetching a URL counts as a critical failure, exactly as it would for a lesson that was uploaded.